An engineer running a batch of report charts wants high-resolution image files and a visible sign that each one was written. The example functions for charts 03, 04 and 28 in Task 4 of the initiating-coverage skill, in Anthropic's anthropics/financial-services repository, all finish with the same four steps. This is the ending for chart 28, the DCF sensitivity heatmap:

```python
plt.tight_layout()
plt.savefig('chart_28_dcf_sensitivity_heatmap.png',
            dpi=300, bbox_inches='tight', facecolor='white')
plt.close()
print("✓ Created: chart_28_dcf_sensitivity_heatmap.png")
```

First `plt.tight_layout()` adjusts the layout. Then `plt.savefig` writes a PNG at 300 DPI, the resolution Task 4 specifies for its output, with a tight bounding box and a white background. Next `plt.close()` closes the figure, and the print statement gives a "✓ Created:" confirmation with the filename. Charts 03 and 04 differ only in the filename.